Fee structure is treated as the main driver in the solo path of `/cold-start-interview`, the setup skill of the litigation-legal plugin in Anthropic's claude-for-legal repository. The lawyer picks the type that fits most of their work from four: contingency, hourly/retainer (hourly rate, standard retainer, trust-account mechanics), flat fee, or mixed. Contingency is the default assumption for plaintiff-side personal injury, employment and consumer work. For it, the skill asks the standard percentage, pre-suit vs post-suit rates, the cost-advance posture (client, firm or hybrid), and the exposure at which the lawyer stops taking a case on contingency.